Matching on the string `failed` will not find a person's statement that a claude.ai Security posture control is missing. That string belongs to the results, alongside `passed`, `not_attested`, and `descriptive`. What a person records is an attestation, and it draws on another vocabulary that includes `completed` and `accepted_risk`. The attestation shown as Failed has the identifier `control_failed`; on rated controls it leads to `failed`, while unrated controls remain `descriptive`.